**Why some rules are locked and others aren't**

An engineer at a construction software firm builds a dashboard of the rules that control Claude's access to outside hosts. A few rules come back locked against editing, and she wants the dashboard to explain why.

In the Claude Tag API, a beta available only to Claude Enterprise organizations, these rules are a Bundle's domain entries. An entry has `read_only` set to `true` if it holds a setting that the API can't set. Examples include:

- A condition, which shows up in `match.condition` as a Common Expression Language (CEL) string.
- Its own priority, which moves the entry's place in the order of precedence, the order in which matching entries are checked.
- An approval requirement.

Her dashboard can display a condition when `match.condition` isn't `null`. The API doesn't show the priority, and no field distinguishes an approval-requiring entry from other read-only block entries.